An organization that has rolled out Claude Enterprise needs to know whether the rollout is achieving the objective it set, and reading adoption signals in its analytics helps answer that. It also needs a record of what happened. Claude Academy's course on deploying Claude Enterprise groups both needs under a single decision, the last of its five rollout decisions, which it calls Visibility.